A staff engineer has had two frustrating days with Claude in Slack. On Monday it changed something she wanted to see first. On Tuesday it stopped to ask so often that most of the job was spent waiting for her replies.

Both outcomes can happen when a Claude Tag task, a job given to Claude in a Slack thread, doesn't say who decides what. Without that guidance, Claude judges each case itself. The fix is to tell Claude which decisions it can make alone and which it must bring back before acting:

```text
@Claude update the retry logic the way this thread decided. Handle test failures and lint yourself. Come back to me before changing any public interface, and for anything you're not sure is in scope.
```

These instructions steer Claude but don't restrict it, so a decision that must return to her needs an enforced control too.